Saved references to Agent Skill versions need a review when you drop the `skills-2025-10-02` beta header from Claude Skills API calls. Under the beta, the version identifier in a URL is an epoch-microsecond string. With the header gone, URLs take the version ID instead, which has the form `skver_...`. Any IDs you recorded during the beta that start with `skill_version_` can still be passed as input.